Sisense MCP, the Claude marketplace connector for Sisense, lets users check their Sisense Pulses, which are items in Sisense that can fire and send notifications. From Claude, a user can see what fired, why it fired and the data behind it. One warning applies: running a Pulse on demand sends its notifications if the Pulse fires.